**I do equity research and I'm sizing up the Speeda connector in Claude's marketplace. My understanding is that it has tools for as-reported statements and daily quotes, not just standardized numbers. Correct?**

Yes. Besides offering standardized company financials, the Speeda connector lists `get_as_reported_financial_statements` and `get_daily_quotes` among its tools. Four other tools round out its financial-data set: `get_company_financial_indicators`, `get_company_financial_reports`, `get_business_segments` and `get_element_value`. That makes six tools in this group, named for as-reported statements, financial indicators, financial reports, business segments, daily quotes and element values. All six appear in the tool list on the Speeda page at claude.com/marketplace/plugins/speeda.